**What August 31, 2026 means for Claude on Bedrock and Vertex**

August 31, 2026 is a dividing date for Bedrock accounts and Vertex projects. Those whose first use of Claude on the platform came on that day or later are subject to a possible 400 when they resend thinking blocks after editing the system prompt, tools or earlier messages. Older ones might receive it or might not, and the repair work is identical either way. The date matters for models like Claude Fable 5.1 and Claude Opus 5.5, where the rejection is uncertain while the beta field `thinking.block_binding.prefix_mismatch_behavior` is unset. This rejection comes from the history-editing check, also called preserved thinking.